Some community-garden sites list plots as ordinary links, while others show a drawn map. A plot-finder app needs one click routine that copes with both.

Claude's browser use tool (`browser_toolset_20260801`) covers both through the `target` parameter of its `left_click` member. A call from `claude-opus-5-6` points either at an element reference, a label like `ref_3` taken from earlier `read_page` or `find` output, or at a viewport coordinate. The handler receives `tool_input["target"]` and checks `type`. This Python stub shows the branch:

```python
def click(target):
    if target["type"] == "ref":
        return f"clicked {target['ref']}"
    return f"clicked at ({target['x']}, {target['y']})"
```

The dispatcher calls it as `click(tool_input["target"])`. When `type` is `"ref"`, the reference is in `target["ref"]`. Any other target supplies `target["x"]` and `target["y"]`. The app replaces the return lines with real clicks in its own browser.